The portfolio skill in Anthropic's claude-for-legal ip-legal plugin defers to an existing IP management system. If a user has Anaqua, CPA Global, Clarivate, Alt Legal or a similar system, the skill says that system's docket is authoritative for the user's assets, and the tracker's role is to organize and surface its data, not replace it. Claude is told not to let the user treat the skill's register as the system of record unless the IP management system is sync-integrated.